Tool search on the Claude API produced two measured savings in Anthropic's tests: 45% with 500 tool definitions attached, and 20% from deferring the toolset of a GitHub MCP server. Latency was neutral, and there is no quality cost for tools the task never needs. Input trimming, which removes unneeded input tokens, took a further 21% to 26% off a small triage agent's bill at neutral latency. With tool search, accuracy stayed in the same range as without it.